The Domains page of the parent organization console at admin.claude.com holds the company's verified email domains, and every child organization under the parent shares them. It is part of Claude centralized management, available in beta on Enterprise plans. Each domain signs in through the identity provider chosen for it, or through several providers when split domains are used. A domain that has no identity provider has no single sign-on (SSO) sign-in. A verified domain can belong to only one parent organization.